Observe mode is a Claude Approvals mode in which the **Claude Approvals** check on a pull request ends neutral. GitHub counts a neutral check as passing. The check's title, the text beside its name in the list of checks, starts with **(observe mode)**. A neutral result is not guaranteed, though: in certain cases the check can still wait, fail, be withheld or be missing, such as when the pull request changes a policy or classifier file.